Back from parental leave, Hannah opens Claude Code and lands in a dialog saying that the session can't start yet. She has retried a dozen times, and the message still reads `Your Claude session has expired`.

Retrying won't help with this cause. Her organization's settings have to load before a Claude Code session can start, and the sign-in stored on her machine is no longer valid. In the `Claude Code can't start this session yet` dialog, she selects **Sign in again**, which closes Claude Code. Then, in her shell, she runs:

```bash
claude auth login
```

This command works even while sessions can't start, so being locked out of a session doesn't stop her from signing in. Afterwards she launches `claude` again.